**Hosted on Anthropic** is a hosting option on Microsoft Foundry, and Claude Opus 5.6 requires it on that platform. A developer who wants to run Claude Opus 5.6 through Foundry has to choose this option. The model ID on Microsoft Foundry is `claude-opus-5-6`, the same string that the Claude API accepts.